**The model a colleague uses isn't in the list**

Mei, a researcher at a consultancy, watches a teammate select a model that doesn't appear in her own model picker in Claude. She asks the administrator whether her account is broken.

In a Claude Enterprise organization, a missing model has two possible causes. It may be disabled at the organization level, under Organization settings > Models, or none of the member's custom roles may grant it. An organization-level disable affects everyone, including Owners and Admins, so the scope of the problem points to the cause. Because Mei's teammate in the same organization can see the model, the likely gap is in her custom roles, the permission sets she receives through her groups. The administrator can grant the model in one of her roles or add her to a group whose role grants it.